**Top-level `max_tokens` in a request that uses the advisor tool**

The top-level `max_tokens` of a Claude Messages API request places no limit on what the advisor model writes. This matters for the advisor tool (type `advisor_20260301`, beta header `advisor-tool-2026-03-01`), which lets a faster executor model consult a higher-intelligence advisor model mid-generation. Advisor output is the largest driver of the advisor's cost, so a cost estimate that treats the request-level limit as a bound on advice has no basis. Advice length is controlled separately, through prompting or through a `max_tokens` field on the tool definition.